A database designer at a wedding-planning platform is mirroring Claude's Slack configuration into SQL tables and wants every "kind" column restricted to today's known values. Such a constraint would reject rows as soon as a new kind appears.

The data comes from the Claude Tag API, which is in beta and open only to Claude Enterprise organizations. Six of its `type` fields might gain values at any time:

- a guest policy's `type`
- a reply mode's `type`
- the `type` of a setting's source
- a Bundle target's `type`
- the `type` of a credential's authentication
- the `type` of a domain entry's action

Each of these columns should hold free text, and the import code should store an unrecognized value as a plain string instead of failing on it. The same applies to `error.details.error_code` if the designer also records errors.